Sofia volunteers as the technical lead for a community theatre and is testing tools that let a language model work with the group's shared calendar. Her first draft question has the model create a rehearsal event, and her second asks what time that new rehearsal starts.

Both drafts break rules in Anthropic's MCP Server Evaluation Guide, part of the mcp-builder skill, which covers testing an MCP server (a provider of tools for an LLM). Questions must be independent: none should depend on the answer to another question, and none should assume prior write operations from processing another question. Questions must also require only non-destructive and idempotent tool use, so they should not instruct or require modifying state to arrive at the correct answer. Sofia's first draft modifies state, and her second relies on that write. She replaces them with questions that each stand alone and only read existing events.